**Q: It looks like the Slack bridge for Claude Managed Agents deletes its route signature after replying. Is it meant to work only once?**

A: Yes. `slack_route_sig`, the HMAC in session metadata that proves a reply route came from the bridge, is single-use. Anyone with credentials for the Anthropic workspace can still send another message to a signed session, and its next idle would post their text into the channel. So once the bridge in Anthropic's claude-quickstarts repository has delivered the reply, or decided it never will, it deletes `slack_route_sig` from the metadata and refuses later idles. A retryable failure is treated differently: the signature stays in place so that the retry can still verify.